Refusals that come straight back with no retry, despite client-side fallback middleware on the client, point first to the method being called. The middleware, a beta Claude Platform feature that resends refused requests to listed models, leaves non-beta calls alone. Look at the call site and confirm that the request uses the beta Messages method, for example `client.beta.messages.create`. A fallback list with no entries produces the same symptom, since it switches the middleware off.